**Q: I've heard the PostHog connector lets Claude handle feature flags, including creating and deleting them. Is that accurate, and what are the tools called?**

Yes, the Claude marketplace listing for the PostHog connector says you can control feature flags, and it lists five tools for them:

- `create-feature-flag`
- `feature-flag-get-definition`
- `feature-flag-get-all`
- `update-feature-flag`
- `delete-feature-flag`

The names follow two patterns. Three lead with the verb: `create-feature-flag`, `update-feature-flag` and `delete-feature-flag`. The two "get" tools lead with the noun instead: `feature-flag-get-definition` and `feature-flag-get-all`. Keep that difference in mind when you write the names down.